**Q: `ant beta:worker` on the Anthropic-managed Google Cloud platform: yes or no?**

No. Claude Models on Google Cloud (Anthropic managed), the Claude API that Anthropic operates and you reach through a Google Cloud project, doesn't support the `ant beta:worker` command.

The `ant` CLI itself can be used with the platform: install 1.43.0 or later, set the project and workspace ID, and sign in with `gcloud auth application-default login`. Managed Agents is available as well, through the platform's beta SDK clients such as Python's `AnthropicGoogleCloud`. If you need a self-hosted worker on this platform, plan to write it yourself, because the pre-built workers and the environment key steps don't apply here.